An engineer who holds several patents is wary of any agreement that might open up his whole portfolio. Section 3 of the Individual Contributor License Agreement (CLA) v2.2 for Anthropic's Claude for Financial Advisors project limits the reach of its patent grant. The Contributor gives Anthropic and recipients of software it distributes a perpetual, worldwide, non-exclusive, no-charge, royalty-free patent license, irrevocable except as stated in Section 3, to make, have made, use, offer to sell, sell, import, and otherwise transfer the Work. The "Work" means the products Anthropic owns or manages. The license applies only to patent claims licensable by the Contributor that are necessarily infringed by the Contribution alone, or by its combination with the Work to which it was submitted. His patent claims that do not meet that test fall outside the grant.